**Q: How does Claude total won or created opportunities under the Common Room roi-attribution skill? One query or many?**

That depends on the bucket size. The roi-attribution skill, part of the partner-built Common Room plugin, ties rep activity to Salesforce outcomes. For a bucket of 100 or fewer opportunities, it tells Claude to make one call with `limit` 100 and these properties:

```
[stage, amount, created, close, "recordCount"]
```

Claude then counts the records and sums the amounts itself.

Larger buckets are handled in two parts. Counts come from `recordCount` with `limit` 1, run once per bucket, where a bucket is one combination of month, stage group and opportunity type. Amounts come from paging through the records while requesting only the amount field.